An M&A analyst is about to email a finished peer spreadsheet and worries that something small is still wrong. The later workflow steps of the comps-analysis skill in Anthropic's financial-services repository give him a list. For the statistics, verify that ranges are correct (B7:B9, not B7:B10) and check the quartile logic. For quality control, run the sanity checks, verify formula references, look for #DIV/0! or #REF! errors and compare against known benchmarks. During documentation, date-stamp the analysis. The skill's practical tips add three habits: save templates to reuse, name files with clear dated versions such as "Comps_v1_2024-12-15", and have someone else check the formulas. He asks a colleague to review the formulas before sending.